**Decision guide: which tasks to send to Claude Code cloud sessions**

Cloud sessions, launched on October 20, 2025 as Claude Code on the web, run Claude Code tasks in the cloud from a browser. Anthropic positions the web interface as a complement to an existing Claude Code workflow. The questions below help sort work.

**Is it a question about the codebase?** Anthropic says cloud tasks are especially effective for answering questions about how projects work and how repositories are mapped.

**Is the task routine and well defined?** Bugfixes and routine, well-defined tasks are the second category Anthropic names as especially effective.

**Is it a backend change?** This is the third category. Here Claude Code can use test-driven development, the practice of letting tests guide and check the code, to verify its changes.

**Is the work spread over several repositories?** One interface can run multiple tasks in parallel across different repositories. Pull requests (PRs) are created automatically, and clear change summaries come with the work.

**Is the aim to get separate rate limits?** Moving work to the cloud did not provide that at launch. Anthropic's October 2025 announcement said cloud-based sessions share rate limits with all other Claude Code usage.

**Does the account qualify?** According to an update dated September 23, 2026, cloud sessions were generally available for Pro, Max, Ultra and Team users. Enterprise users qualified with premium seats or Chat + Claude Code seats.